`SessionThread` is the Claude Managed Agents (beta) object that describes one thread, an agent's context-isolated event stream within a session. It carries `id`, `status`, `agent`, `parent_thread_id`, `workflow_run_id`, `archived_at`, and optional `stats` and `usage`. The `status` is `running`, `idle`, `rescheduling` or `terminated`. For the primary thread, which is included in the thread list, `parent_thread_id` is null. `workflow_run_id` is null except on the threads of a dynamic workflow run.